A `PostToolUse` hook that receives no output from a shell command may have run too soon. This can happen in Code sessions of Claude Desktop on 3P, from version 20.24353.0 onward, when the user sends a message while the command is still running. An administrator avoids it with an `env` entry in Claude Code managed settings that sets `CLAUDE_CODE_DISABLE_BACKGROUND_TASKS` to `1`:

```json
{
  "parentSettingsBehavior": "merge",
  "env": {
    "CLAUDE_CODE_DISABLE_BACKGROUND_TASKS": "1"
  }
}
```

The `parentSettingsBehavior` line matters on a device with no earlier managed settings, where omitting it can replace Claude Desktop's policy and sandbox.